Questions about how an existing or future Model Context Protocol (MCP) transport handles framing and delivery, carries request and envelope metadata, deals with cancellation and termination, manages its connection lifecycle or stays backward compatible all belong to one area. Whether a topic is part of a binding or part of core protocol semantics is settled by the current specification's transport overview. The area is named Transport Bindings, and the MCP Transports Working Group has it in scope.